**Q: Total beginner here. My company uses a Claude apps gateway and I work in VS Code. Do I need to open a terminal to sign in to it?**

No, as long as your version is recent enough. Claude Code 2.1.316, released October 31, 2026, added sign-in to a Claude apps gateway directly from the VS Code chat panel, with no terminal needed. The chat panel is the place in VS Code where you talk to Claude, so the gateway sign-in happens in the same spot where you work. The feature was listed for VS Code, and it arrived in 2.1.316, so an older version needs updating first.